Before a company-wide rollout, a DevOps engineer wants to try pushing an MCP server to Claude Code from a copy running on his own laptop. He points the managed entry at a plain `http://` address on `localhost`, and the server never shows up.

Entries under `managedMcpServers`, the managed setting that provides remote servers to every user (Claude Code v2.1.259 or later), must use an `https://` URL. Claude Code refuses plain `http://`, and `localhost` gets no exemption. The failing entry is dropped and a notice appears in `/status`.

The `type` is checked too. It must be `http` or `sse`, and `streamable-http` works as an alias for `http`, just as it does in a project `.mcp.json` file. He tests against a deployment served over HTTPS instead:

```json
{
  "managedMcpServers": {
    "search": {
      "type": "streamable-http",
      "url": "https://search.example.com/mcp"
    }
  }
}
```